**Q: I'm brand new to Anthropic's Enterprise Search plugin and have barely hooked anything up. What happens when I search, and how do I add a tool that's missing?**

With few or no sources connected, the plugin's source-management skill tells Claude to list the sources you do have and suggest connecting more in your MCP settings. Its suggested message explains why: "The more sources you connect, the more complete your search results."

If you ask about a specific tool that isn't connected, the skill gives three steps:

1. Open your MCP settings.
2. Add that tool's MCP server configuration.
3. Authenticate when prompted.

After the tool is connected, it is included in future searches automatically.